**Tool reference for the IDC Quanta connector**

The IDC Quanta connector, which links Claude to IDC's research library, exposes 24 tools. A tool here is a named operation that the connector makes available to Claude. Every name begins with one of four prefixes, and the marketplace listing gives the names without individual descriptions.

| Prefix | Number of tools |
|---|---|
| `document-download` | 1 |
| `qda` | 7 |
| `search` | 4 |
| `techleader` | 12 |

*Search and documents.* Four tools carry the `search` prefix: `search_get_full_document`, `search_lookup_entities`, `search_search_data_products` and `search_search_documents`. A fifth document tool, `document-download_search_download_document`, is the only one under the `document-download` prefix.

*The qda group.* All seven names repeat the prefix, so each starts with `qda_qda_`. Four of them are list tools: `qda_qda_list_attributes_values`, `qda_qda_list_datasets`, `qda_qda_list_libraries` and `qda_qda_list_profiles`. The other three are `qda_qda_execute_query`, `qda_qda_export` and `qda_qda_gather_context_for_dataset`.

*The techleader group.* This is the largest set, accounting for half of the connector's tools, and it covers markets, products and vendors. Eight of its names use the verb `get`:

- `techleader_get_market`
- `techleader_get_market_requirements`
- `techleader_get_market_vendor_details`
- `techleader_get_market_vendor_ratings`
- `techleader_get_product`
- `techleader_get_vendor`
- `techleader_get_vendor_info`
- `techleader_get_vst_data`

The remaining four use the verb `list`:

- `techleader_list_market_categories`
- `techleader_list_markets`
- `techleader_list_products`
- `techleader_list_vendors`

Adding the groups together gives 1 + 7 + 4 + 12, which matches the total of 24 tools for IDC Quanta.